# Questions to settle before adopting workload authorization grants

Workload authorization grants (WAG) let an agent in Claude Managed Agents authenticate to an OAuth-protected MCP server under its own identity. These answers cover access, permissions, and retention.

**Is WAG generally available?**
No. It is a beta on the Claude API, and an organization gets it by submitting the request form at https://claude.com/form/workload-authorization-grants. HTTP requests carry the beta header:

```text
anthropic-beta: managed-agents-2026-04-01
```

**Does any MCP server work?**
The server has to support WAG. Its documentation is where you confirm that.

**What has to exist on the Claude side?**
You need an agent that declares the MCP server. You also need permission to create vaults, which hold credentials, and the credentials themselves in the workspace where your agents run.

**Which role has that permission?**
The answer depends on the workspace.

| Where the agents run | Role with permission |
|---|---|
| Default Workspace | `developer` organization role |
| Any other workspace | Workspace Developer role |

**How do I authenticate when creating the vault and the `wag` credential?**
Three methods are supported: CLI sign-in, Workload Identity Federation, and a Developer API key. An Admin API key is not among them.

**Is the feature eligible for zero data retention (ZDR)?**
It isn't, apart from self-hosted Managed Agents under Legacy ZDR. A session is a stateful resource, and its transcript persists until you delete it.